Four, three, three, and zero: those are the numbers of models from one Claude family that can script tool calls in a code execution container, counted by platform. The four belong to the Claude API, the two threes to Claude Models on Google Cloud (Anthropic managed) and Microsoft Foundry (hosted on Anthropic), and the zero to Claude Platform on AWS. The family is Claude Mythos and the feature is programmatic tool calling. Mythos 5.2, 5.1, and 5 make up each three, and the Claude API adds Claude Mythos Preview.